**Worked example: which permission mode governs an `@claude` mention**

In the anthropics/claude-code GitHub repository, the workflow `claude.yml` answers `@claude` mentions. Suppose someone mentions `@claude` and the workflow runs the Claude Code action, `anthropics/claude-code-action`. Two permission mode flags are involved, and the repository's CLAUDE.md explains which one takes effect.

*Step 1: the action sets a mode.* For mentions, the Claude Code action itself sets this flag:

```
--permission-mode acceptEdits
```

*Step 2: the workflow sets another.* The workflow's `claude_args` input carries the flag that every step running the action in this repository passes:

```
--permission-mode auto
```

*Step 3: order decides.* The flag from `claude_args` comes after the one from the action and replaces it. The mention is therefore handled under `auto`, not `acceptEdits`.

*Step 4: a tool call needs permission.* Suppose the run attempts a tool call that needs permission and that the step's allowed tools do not cover. Under auto mode, CLAUDE.md says, such a call runs only if Claude Code's safety review passes it. If the review does not pass it, the call does not run.

*Step 5: the model condition.* The outcome in step 4 depends on the model. CLAUDE.md says to use `claude-opus-4-6` or a newer model, because on an older model Claude Code falls back to its default permission mode. A workflow that passed `--permission-mode auto` but ran on a model older than `claude-opus-4-6` would end up in the default mode despite the flag.

Auto mode does not replace tool restrictions. The step should still allow only the tools that its job needs and keep any `--disallowedTools` list it has.